Lena's nightly job that adds staff to groups sometimes fails, and her log shows only "400". That number alone doesn't tell her which problem occurred.

The Claude API's Add RBAC Group Member endpoint (`POST /v1/organizations/rbac_groups/{rbac_group_id}/members`), which adds a User to an RBAC Group, can fail in two ways. Like any method, it can return the general HTTP errors. It also has endpoint-specific errors, and the code for each of those is the value of `error.details.error_code` in the response body.

Lena should log that field next to the status. Two specific codes, `rbac_group_grants_owner_access` and `rbac_group_owner_access_unconfirmed`, share HTTP status 400, so the field is what tells them apart. Her handler still needs a branch for general HTTP errors. The endpoint belongs to the RBAC Groups API, available to Claude Enterprise organizations only.